A logistics software company runs live chat, overnight bulk jobs and token estimates through the Claude API for hundreds of dispatchers. Its engineer, Rafael, has registered each dispatcher but can't work out how to tell the API which person a given call belongs to.

What he registered are user profiles, a beta Claude API feature. A user profile is a record of an entity that a platform serves through the API, such as an end-user of the platform's product or a company to which the platform resells Claude access.

To attribute a request to that entity, Rafael puts the profile's `id` in a request header:

```
anthropic-user-profile-id: uprof_...
```

Messages requests, Message Batches requests and token counting requests can all send the `anthropic-user-profile-id` header, so his chat calls, bulk jobs and estimates are each covered.